Dusty Rose and Clay are two of the four colors in Desert Rose, a theme in the theme-factory skill of Anthropic's anthropics/skills repository. Dusty Rose has the hex code `#d4a5a5` and serves as the theme's soft primary color. Clay has the hex code `#b87d6d`, and the theme file labels its role as "Earthy accent".